The `extract_numbers.py` script is the tool that Anthropic's ib-check-deck skill, part of the Pitch Agent plugin, uses to check number consistency in an investment banking deck. The skill has Claude run it on the text collected from the slides:

```bash
python scripts/extract_numbers.py /tmp/deck_content.md --check
```

As input the script expects markdown-like text with slide markers, each marker followed by the text of that slide:

```
## Slide 1
[slide 1 text content]

## Slide 2
[slide 2 text content]
```